Why did the second model know the runner's goal but rewrite the week-one schedule from scratch? A developer of a marathon coaching app asks this after reading a log. In it, `claude-sonnet-5` restated the goal, fetched the training history with a tool, got the result, drafted week one, and then refused. Another model took over.

Position explains it. With Resumable Messages, a beta feature enabled under the `resumption-2026-10-08` header, the model that takes over a refused turn sees the refusing model's text only when a tool result comes after that text. The restated goal preceded a tool result, so it was visible. The week-one draft had no tool result after it, so the other model started it again after the `fallback` block, which marks the takeover.

The app should show the goal and the new schedule, hide the old draft, and keep both drafts' complete blocks in `messages`.